Get Workspace Member, Update Workspace Member and Delete Workspace Member are the Claude API endpoints that act on a single member of a workspace. All three use a path with two parameters, `{workspace_id}` and `{user_id}`. `GET` retrieves the member, `POST` updates the member, and `DELETE` deletes the member.

```
GET    /v1/organizations/workspaces/{workspace_id}/members/{user_id}
POST   /v1/organizations/workspaces/{workspace_id}/members/{user_id}
DELETE /v1/organizations/workspaces/{workspace_id}/members/{user_id}
```